Logging the exit code and error stream of code that Claude executed looks the same for both result blocks in the Anthropic Go SDK. Standard output is where care is needed, because it can't be read when the result is encrypted. The fields are `Content.ReturnCode`, `Content.Stderr` and `Content.Stdout`, and `CodeExecutionToolResultBlock` shares the first two with `BashCodeExecutionToolResultBlock` while providing the third only for unencrypted results.

```go
if b, ok := block.AsAny().(anthropic.CodeExecutionToolResultBlock); ok {
    if b.Content.Type == "encrypted_code_execution_result" {
        // skip Stdout here
        fmt.Println(b.Content.ReturnCode, b.Content.Stderr)
    }
}
```